The people-report skill, part of the human-resources plugin in Anthropic's knowledge-work-plugins repository, asks the user to upload a CSV or describe their data. Fields it calls helpful are employee name or ID, department, team, title, level, location, start date and manager. Three more carry conditions: end date if applicable, compensation if relevant, and demographics for diversity reports, if available.